**Strings to copy exactly when building agents on the Claude API**

Several agent features depend on literal values. These five are easy to alter or swap by accident.

**`browser_toolset_20260801`.** This is the type of the one `tools` entry that enables browser use, in which Claude drives a browser that your application runs. The entry has no `name`, and the request needs no beta header.

```json
{"type": "browser_toolset_20260801"}
```

It brings in member tools such as `navigate`, `read_page`, `left_click`, `type` and `screenshot`. Four members are off by default: `javascript_exec`, `file_upload`, `read_console` and `read_network`.

**`"toolset_name": "browser"`.** Claude attaches this field to every browser `tool_use` block. An application that handles the calls itself repeats it on every `tool_result`.

**`Not executed: an earlier action in this turn failed.`** Once a browser action fails, the executor reports that call with `is_error: true` and a description, then runs nothing further in the turn. Each remaining call gets `is_error: true` and this sentence, word for word.

**`context-management-2025-06-27`.** Context editing, which removes stale content from a transcript, uses this beta through `client.beta.messages.*`. Its strategy types go in `context_management.edits`: `clear_tool_uses_20250919` for old tool results and `clear_thinking_20251015` for thinking blocks.

**`compact-2026-01-12`.** This beta pairs with the type `compact_20260112` and belongs to compaction, a separate feature that summarizes. Neither value is part of context editing, so someone who wants old tool results pruned should reach for `clear_tool_uses_20250919` under the context editing beta.